# Finding a Claude model ID on Amazon Bedrock and sending a first cURL request

Amazon Bedrock uses two kinds of identifiers for Claude. A base model ID, such as `anthropic.claude-opus-5-6`, names the model. An inference profile ID adds a routing prefix and a period, as in `global.anthropic.claude-opus-5-6`, and is the value you normally pass when calling.

**Step 1: See the catalog.** This Boto3 (Python) script prints the base model IDs of all Claude models available through Bedrock:

```python
import boto3

bedrock = boto3.client(service_name="bedrock")
response = bedrock.list_foundation_models(byProvider="anthropic")

for summary in response["modelSummaries"]:
    print(summary["modelId"])
```

**Step 2: See what your region can call.** The AWS CLI prints inference profile IDs. Swap `us-west-2` for your own region:

```bash
aws bedrock list-inference-profiles --region us-west-2
```

**Step 3: Check data retention.** Claude Opus 5.6 is a Covered Model, a category that carries a data retention requirement. Make sure that you meet the requirement before calling it.

**Step 4: Send the request.** Export your AWS CLI credentials into environment variables, and let cURL sign the call to the `bedrock-runtime` endpoint with AWS SigV4:

```bash
eval "$(aws configure export-credentials --format env)"

curl https://bedrock-runtime.us-west-2.amazonaws.com/model/global.anthropic.claude-opus-5-6/invoke \
  --aws-sigv4 "aws:amz:us-west-2:bedrock" \
  -u "$AWS_ACCESS_KEY_ID:$AWS_SECRET_ACCESS_KEY" \
  -H "x-amz-security-token: $AWS_SESSION_TOKEN" \
  -H "content-type: application/json" \
  -d '{
    "anthropic_version": "bedrock-2023-05-31",
    "max_tokens": 1024,
    "messages": [{"role": "user", "content": "Hello, world"}]
  }'
```

The profile ID from step 2 sits in the URL path, between `/model/` and `/invoke`. The JSON body holds `anthropic_version`, `max_tokens` and `messages`.